**`ANTHROPIC_API_KEY` for the Kotlin MCP client**

`ANTHROPIC_API_KEY` is the environment variable that holds the Anthropic API key in the Kotlin version of the Model Context Protocol (MCP) "Build an MCP client" tutorial. The key itself comes from the Claude Console. Set the variable with `export`, replacing the placeholder text with the real key:

```bash
export ANTHROPIC_API_KEY='your-anthropic-api-key-here'
```

Warning: the value of `ANTHROPIC_API_KEY` must be kept secure.